**We're about thirty replies deep in a Slack thread and someone suggested pulling Claude in. Do I have to paste in everything we said so far so it has context?**

No pasting needed. With Claude Tag (Claude working in your Slack workspace), the messages in the thread where you mention it are readable to Claude. When you type `@Claude` partway through a conversation, it also receives the thread's root message and the earlier replies as context. So you can write something like `@Claude summarize the options we discussed above and list the open questions`, and it works from what the thread already contains.